totalVI is the scvi-tools model that the scvi-tools skill in Anthropic's Bio-Research plugin sets up for CITE-seq data, which has both RNA and protein measurements. The RNA stays in `adata.X`, and the protein counts are stored separately as a numpy array in `adata.obsm["protein_expression"]`. The `protein_expression_obsm_key` argument gives the model that key.

```python
adata.obsm["protein_expression"] = protein_counts  # numpy array

scvi.model.TOTALVI.setup_anndata(
    adata,
    layer="counts",
    batch_key="batch",
    protein_expression_obsm_key="protein_expression"
)
```